"Make it like the Harbor Street one." That is the only quality standard at a small architecture studio whose developer is automating site-survey summaries. Everyone agrees that one old summary is excellent, but nobody can list the reasons.

Claude Managed Agents (beta) offers outcomes for this kind of deliverable: the client sends a `user.define_outcome` event, and an independent grader checks each draft against a required Markdown `rubric`. A developer without a rubric can have Claude analyze a known-good artifact and turn that analysis into one.

Here, the developer gives Claude the Harbor Street summary, asks what it contains and how it is organized, and rewrites the findings as explicit criteria, such as "lists every measured room with its dimensions." The result goes into the event as `{"type": "text", "content": ...}`, or is uploaded once with the Python SDK's `client.files.upload(...)` and reused as `{"type": "file", "file_id": ...}`.